**Timeline: from request to weekly note in the catalyst-calendar skill**

This sequence traces the `catalyst-calendar` skill in the equity-research plugin of Anthropic's anthropics/financial-services GitHub repository. The skill tracks catalysts, meaning upcoming events that could move the stocks an analyst covers.

**The request.** An analyst asks "what's coming up" or mentions "upcoming events". Both are trigger phrases for the skill, as are "catalyst calendar", "earnings calendar", "event calendar" and "catalyst tracker".

**Step 1, define the coverage universe.** Four things are settled here: which companies to track (given as tickers or names), the sector or industry focus, whether macro events are included, and the time horizon. Fed meetings, economic data and regulatory deadlines are the macro examples, and the horizon is the next 2 weeks, month or quarter.

**Step 2, gather catalysts.** Upcoming events are identified for each company.

**Step 3, calendar view.** The events are arranged in a table.

**Step 4, weekly preview.** Each week, the skill has Claude generate a forward-looking summary in three parts. This week's key events come first. An earnings entry gives consensus earnings per share (EPS), the team's estimate and the key metric to focus on. Another kind of event is explained by why it matters for specific stocks, and a macro release is described through expectations and positioning. An early heads-up on next week follows, and position implications close the note.

**Step 5, output.** The calendar and the preview are produced as deliverables.